**Q: If I delegate a task to Claude Cowork, which parts stay with me, and how well should I already know the work?**

A: Austin Lau, growth marketing lead at Anthropic, advises picking tasks where you already know what good looks like. His test is that you're familiar enough with the shape of the output to tell in 15 seconds whether it is right, wrong or 70% there. The thinking stays with you at both ends: deciding what you want at the start, and deciding if the result is right at the end. What you hand to Claude Cowork is the boring middle, which Lau lists as extracting, compiling, reconciling and reformatting.